DoorDash introduced Claude Code, Anthropic's coding agent, sometime in 2025, according to co-founder and CTO Andy Fang. He gave that date in an Office Hours conversation with Boris Cherny, the creator of Claude Code at Anthropic. Fang did not treat the launch as the turning point. He placed "the true inflection point" probably at the beginning of 2026 or late in 2025. Since then, he said, DoorDash had seen a correlation between adoption of Claude Code and the throughput of its teams.